At Emeka's company, a set of in-house skills spells out how commits and pull requests are written. He wants Claude Code to work from those skills alone, without its default version-control guidance alongside them.

`CLAUDE_CODE_DISABLE_GIT_INSTRUCTIONS` suits people who use their own git workflow skills. Setting this Claude Code environment variable to `1` removes the built-in commit and PR workflow instructions from Claude's context. It also removes the git status snapshot, so Emeka should expect both to be gone.

```json
{
  "env": {
    "CLAUDE_CODE_DISABLE_GIT_INSTRUCTIONS": "1"
  }
}
```

Placed under `env` in a `settings.json` file like this, the variable applies every time `claude` runs. When it is set, it takes precedence over the `includeGitInstructions` setting.